# Where a Claude Plugin Lives and Where It Works

A plugin is a group of files that teaches Claude how to do a specific job. Its main working parts are skills, which hold knowledge and workflows, and it can also include connectors that link Claude to tools and sub-agents that help with complex tasks.

Access depends on the subscription. Every paid Claude plan includes plugins: Pro, Max, Ultra, Team, and Enterprise. An individual subscriber on Pro can therefore use plugins, and so can an employee whose company is on Enterprise.

A plugin is not confined to one part of Claude. The skills that it carries are available in three places: in conversations, in tasks, and in Claude Code. An analyst whose finance plugin contains a `/monthly-close` skill has that skill on hand during an ordinary conversation, while running a task, and when working in Claude Code.

Storage explains part of this reach. When a person adds a plugin in Claude on the web or in Claude Desktop, the plugin is saved to that person's account. Since it belongs to the account, it follows the person to Claude Code as well. A plugin built through Customize > Plugins > Add > Create with Claude is added this way: Claude presents the finished plugin as a file card, and selecting Save plugin adds it to the account.

One exception matters in a workplace. The account rule describes plugins that a user adds personally, and plugins distributed by an organization work differently, because an admin handles their distribution.